The MCP message helper, one of the Anthropic SDK's client-side MCP helpers, takes Model Context Protocol (MCP) prompt messages and converts them to Claude API message format. Four languages name the argument `message` and three name it `messages`:

- Python: `mcp_message(message)`
- Go: `mcp.ToMessage(message)`
- PHP: `BetaMcp::message($message)`
- Ruby: `Anthropic::Mcp.message(message)`
- TypeScript: `mcpMessages(messages)`
- C#: `BetaMcp.Messages(messages)`
- Java: `BetaMcp.mcpMessages(messages)`

It is intended for code that manages its own MCP client connection.